**Have a Zoom access token, no saved response. API call to list its scopes?**

The OAuth scopes-architecture guide in the Zoom plugin, a partner-built plugin in Anthropic's knowledge-work-plugins GitHub repository, gives this command as the API call for getting a token's scopes:

```bash
curl -H "Authorization: Bearer {access_token}" \
  https://zoom.us/oauth/token
```

Replace `{access_token}` with the token you want to inspect. It goes in the `Authorization` header as a bearer token, and the request targets `https://zoom.us/oauth/token`. Scopes are the permissions Zoom OAuth uses to limit API access. The guide also describes reading them from the `scope` field returned when a token is issued, in both Server-to-Server OAuth and User OAuth.